An `apiKeyHelper` set in a machine's managed settings file or MDM policy isn't in effect when server-managed settings, which Claude Code fetches from Anthropic, are the selected managed source. Claude Code v2.1.314 or later then refuses prompts in a session that would use a saved claude.ai login, but only when two conditions both hold. First, the file or policy turns on a cloud provider, or any source sets an API address other than Anthropic's. Second, the server-managed settings set no helper and don't name Anthropic's API address.